The ToolUniverse integration for Claude offers AI models and scientific workflow tools in addition to databases. AlphaFold handles protein structure prediction, BLAST handles sequence similarity searching, ADMET-AI supplies drug property prediction models, and ChemTools supplies chemical informatics utilities. Visualization tools cover molecular and data visualization. The integration is a desktop extension in the Claude Desktop App, and ToolUniverse disclaims responsibility for the accuracy, completeness, or continued availability of external resources.